**AWS role session length in Claude Tag**

A role session is the period for which Claude holds credentials for an AWS role connected through Claude Tag's federated agent access. It lasts 1 hour. Claude obtains the session through an exchange with AWS, and that exchange doesn't ask for a longer session. As a result, raising the IAM role's maximum session duration in AWS has no effect on how long Claude's session runs.